**Briefing: the two live dashboards in Claude for Manufacturing**

*Subject.* The Claude for Manufacturing plugin maintains two live dashboards, the Operations dashboard and the Quality Register. The plugin classes both as internal pages.

*What each carries.* The Operations dashboard shows priced downtime, meaning lost production time costed with the plant's downtime cost per hour. The Quality Register shows customer names and customer-notification deadlines.

*Who can see them.* Each page stays private until the user shares it. No skill in the plugin does the sharing.

*Required warning.* Whenever a run reports the Quality Register's URL, the plugin's instructions require this text directly after it:

> Internal: it lists customer names and notification deadlines. Check who you share it with.

*What the register leaves out.* The NCR (nonconformance report) and the 8D (the problem-solving report that the plugin also writes) appear on the register by reference only. The content of a redacted customer pack never goes onto it.

*Relation to the rate rules.* Priced downtime is built from commercially sensitive values, and the plugin's audience rule keeps those values to a short list of places. They may be shown on the internal cost-basis sheet, on the internal margin line, as priced downtime in the morning report, and a single time in the approval draft at step 10 of the `onboarding` skill, where the plant checks them. A person about to share the Operations dashboard is therefore sharing an internal figure, and a person about to share the Quality Register is sharing customer names and deadlines.